**New to this. Do I have to give my Claude Code footer link a label, and why is mine cut off?**

The label is optional. In Claude Code's `footerLinksRegexes` setting, which turns regex matches in tool results and Claude's replies into clickable badges below the input box, an entry without a `label` shows the matched text itself. This entry would display `PROJ-1234` when that key appears:

```json
{
  "footerLinksRegexes": [
    {
      "type": "regex",
      "pattern": "\\b(?<key>PROJ-\\d+)\\b",
      "url": "https://issues.example.com/browse/{key}"
    }
  ]
}
```

The cut-off you're seeing is a fixed bound: labels are truncated to 28 display columns. To keep the important part visible, write a short `label` such as `"{key}"`, which is filled from the named capture group in `pattern`.